A request addressed to `docs.abc123.tunnel.anthropic.com` is still encrypted when `tunnel-client` passes it along inside the organization's network. The next component decrypts it, uses the hostname to find the `docs` route, and delivers it to the Model Context Protocol (MCP) server behind that route. The same component sends the reply back encrypted, via `tunnel-client`, to Claude. In the Claude Enterprise MCP tunnel stack, this component is `mcp-proxy`.